Wei leads operations at a travel company that plans to run many agents on long jobs. She has three questions for her engineers: what happens to logins and progress during a run, how they will learn why an agent did something, and whether the setup will go stale when models improve.

Anthropic answers each for long-running agents built and deployed at scale on the Claude Platform. Under "Security by design," credentials stay out of the sandbox, encryption is built in, and state persists automatically. Under "Observable end to end," session tracing records what every agent did and why, with built-in analytics to improve agent performance. Under "Built for Claude," Anthropic says the underlying harness is optimized for Claude, and adds, "As the model improves, your agents improve with it." Wei's second question is the one that session tracing answers.